**Q: Aren't MCP tasks just a way to run long tool calls in the background? I assumed they only applied to tools.**

They were designed more broadly than that. SEP-1686 (Tasks), the Model Context Protocol proposal created 2025-10-20, made the task a generic request augmentation mechanism instead of a tool-specific or method-specific one, with the aim of maximizing protocol simplicity and flexibility. A task lets a requestor make a call now and fetch the result later. In that design any request type can carry task metadata: tool calls, `resources/read`, `prompts/get`, `sampling/createMessage`, and request types added in the future. Each server still chooses which requests it supports tasks for.

The proposal is preserved as a historical record of the experimental tasks feature shipped in the `2025-11-25` specification, and the draft specification moves tasks into the `io.modelcontextprotocol/tasks` extension (SEP-2663).